**Q: Quick check: if no tab is specified on a browser `type`, `wait` or `zoom` call, it just uses whichever tab is active?**

That's correct for the browser toolset in the Claude beta Messages API. `BetaBrowserTypeInput`, `BetaBrowserWaitInput` and `BetaBrowserZoomInput` each include `tab_id`, an optional field whose type is string or null. It names the tab that the action applies to, and omitting it makes the action default to the active tab. The other fields differ by tool: `type` needs `text`, `wait` needs `duration`, and `zoom` needs `region`. This `wait` input has no `tab_id`, so it applies to the active tab:

```json
{ "duration": 5 }
```